**One place for upstream API keys and headers in an MCP server**

An API key, a `User-Agent` and a version header are examples of what an upstream API may demand, and an MCP server should send them from one location that all of its tools share. The mcp-builder skill's Node/TypeScript v2 guide places that client at module scope and makes its requests with `fetch`, which is built into Node 20+. All tools go through this function, which the guide calls `apiRequest`. Its example sets the headers like this:

```typescript
headers: { Authorization: `Bearer ${API_KEY}`, Accept: "application/json" },
```